The **Add** button on the **Plugins > Skills** page of Claude Desktop is how a Claude for Government user brings in a new skill, a set of instructions that Claude loads when a task matches. It applies only if administrators let members create skills. After clicking **Add**, the user selects **Create a plugin** to write a skill or **Upload plugin** to upload a skill file. Versions earlier than 19.39161.0 label these **Create a skill** and **Upload skill**. The user can also ask Claude, while working on a task, to save a workflow as a skill.